**One more line on the go-live checklist**

A regional football league has finished connecting its fixtures and referee-assignment server to Claude Enterprise. The league's gateway decrypts all outbound traffic with no exceptions. Test queries work, and the volunteer admin is about to mark the task done.

One action remains: revoke the setup token. An MCP tunnel has a setup token, whose holder can add or revoke a certificate authority (CA) on the tunnel, and a connect token. When a forward proxy inspects all connections, it can read both of them, along with the tunnel hostnames. Anyone holding the pair can impersonate the stack's own proxy, `mcp-proxy`. Revoking the setup token once setup is over is the prescribed response.

The league should keep full inspection only if it trusts the forward proxy with both tokens. The alternative is exempting the tunnel client, which hides the connect token.